A failed call is no evidence about what data a connector contains, and the `/pre-meeting` skill in Anthropic's Claude for Financial Advisors plugin translates error markers with that in mind:

```
In the read:      — not available ([connector] returned an error: …)
In the prep doc:  — pending [connector]
```

The error text is quoted with the pending marker. Fields that the same read did fill are entered unchanged and never get a pending label. A subagent read with this mix of answered and errored calls carries the status `OK`.